`/effort` is the Claude Code command for setting an effort level, and at an earlier point it became a per-model setting. Version 2.1.280 changed what happens to a level saved before that switch: it no longer applied to newly released models such as Claude Opus 5.5. Those models start at their own default effort and stay there until the user picks a level.